**Who is recorded as denying a Connector Request by API**

When a Claude Enterprise organization denies the members waiting on a directory connector through the Claude API, the denial is attributed to the API key that made the call, and it gets a single new identifier. The key is used as `resolved_by` and the identifier is the `resolution_id`. This is the behavior of Deny Connector Request, `POST /v1/organizations/connector_requests/{directory_connector_id}/deny`, in the beta Connectors API (header `anthropic-beta: ce-connectors-2026-09-16`). Organizations on Claude Platform (Claude Console) and organizations with HIPAA readiness enabled have no access to that API.